Confirming where a CLI login points is useful before running a script that creates agents or sessions through the Claude API. A developer needs the organization and workspace of the login, and needs to know whether an environment variable has overridden it. The `ant` CLI, the command-line tool for Claude Platform, handles both checks with a single command, `ant auth status`, which names the organization and workspace and warns about such an override.